**Compliance API: two workspace changes that depend on it**

The Compliance API gates two changes to a Claude Platform workspace. One is turning on Enterprise Frontier Safeguards (EFS), and the other is turning off Anthropic Human Review. While the Compliance API is off, Anthropic refuses both. A platform offering EFS to its customers fixes the refusal by turning on the Compliance API and then making the workspace change.